**Q: We already use GoHighLevel for a lot more than appointments. Am I right that the MakeBox salon plugin reaches beyond salon tasks?**

That's right. The Claude marketplace listing for Beauty Salon CRM by MakeBox says you get all MakeBox tools for GoHighLevel, not only the ones for salon work. The listing puts the count at more than 700 actions and names areas including contacts, conversations, calendars, deals and workflows. For those other parts of GoHighLevel, the plugin has a component called `more-gohighlevel-tools`, intended for when no other installed skill fits. Keep in mind that the plugin is not a CRM on its own; your GoHighLevel has to be connected through MakeBox.